# Worked Example: Returning a Tool Error from a TypeScript MCP Server

The best practices reference in the mcp-builder skill (`anthropics/skills` repository) shows how a tool on an MCP server should report a failure to its client. Its TypeScript example reads:

```typescript
try {
  const result = performOperation();
  return { content: [{ type: "text", text: result }] };
} catch (error) {
  return {
    isError: true,
    content: [{
      type: "text",
      text: `Error: ${error.message}. Try using filter='active_only' to reduce results.`
    }]
  };
}
```

**The success path.** When `performOperation()` completes, the tool returns an object whose `content` array holds one text item carrying the result.

**The failure path.** When the operation throws, the `catch` block still returns a result object, this time with `isError: true`. That follows the reference's rule that tool errors are reported within result objects and not as protocol-level errors. The same list of rules says to use standard JSON-RPC error codes.

**The message.** The text joins `error.message` to a suggested next step, which here is to try a filter to reduce results. The reference asks for error messages that are helpful and specific and that suggest next steps.

**Rules that apply alongside the snippet.** The reference says not to expose internal implementation details and to clean up resources properly on errors. Its security guidance adds that internal errors should not be exposed to clients, that security-relevant errors should be logged server-side, and that messages should be "helpful but not revealing". The example contains no logging or cleanup code, so those two duties remain for the server's author to implement.